**Building a progress display for tool arguments**

An agent dashboard that shows each tool argument as it appears can't count on a steady trickle from the Claude API. On one streamed call the parameters may turn up individually, and on another the whole input may land together when the call ends. Both deliveries are possible for strict tool use, the structured outputs feature switched on with `strict: true` on a tool.